**Q: Moving the commerce-agents demos to Vertex AI, and maybe Foundry later. I think only the Haiku memory model id needs respelling and the Sonnet and Opus ones stay put. Have I got that right?**

Yes, for the repository's defaults. Per the commerce-agents deployment guide, `claude-sonnet-5-5` and `claude-opus-5-5` are written the same on GCP Vertex AI and Microsoft Foundry. The `memory_model` default, `claude-haiku-4-5-20251001`, changes on both. Vertex writes dated snapshots with `@`, giving `claude-haiku-4-5@20251001`. Foundry takes the name of a deployment in your resource; the default names match the dateless first-party ids, so it becomes `claude-haiku-4-5`. Because a Foundry value is a deployment name, confirm it against your own resource. Managed Agents takes first-party ids.